**Sync from GitLab: adding the marketplace**

**Sync from GitLab** adds a GitLab-hosted plugin marketplace to a claude.ai organization once a GitLab configuration (public beta) exists for the host. In **Organization settings**, select **Add** on the **Plugins & skills** page, or **Add plugins** on the **Plugins** page, and then choose **Sync from GitLab**. Identify the project by its HTTPS URL, for example:

```
https://gitlab.example.com/platform/claude-plugins
```